**Why does an MCP resource have both a name and a title? They look redundant to me, and I don't know which one my client should put on screen.**

They serve different readers. On a `Resource` in the Model Context Protocol (MCP) 2026-07-28 schema, the required `name` is intended for programmatic or logical use. The optional `title` is for UI and end-user contexts: it should be human-readable and easy to understand, even for people unfamiliar with the domain's terminology.

```json
{
  "uri": "file:///project/README.md",
  "name": "README.md",
  "title": "Project Documentation"
}
```

For this resource, your client would display "Project Documentation". When a server leaves `title` out, `name` should be used for display, so the user would see "README.md". Past versions of the spec used `name` as the display name, and it remains the fallback.